**Agent Skills, documents, images and batches on Google Cloud**

Agent Skills, in pre-built and custom form, are available on Claude Models on Google Cloud (Anthropic managed), the Anthropic-run Claude API reached through a Google Cloud project. For documents and images, the offering has PDF support, vision, citations and search results. Batch processing serves bulk workloads, and multilingual support is included. Data residency is available, as is OpenTelemetry, which covers API tracing and SDK tracing. None of these carries a beta label.